# Reading lab: three abridged Security posture entries

These trimmed entries illustrate controls from the Compliance API's Security posture endpoint. An attestation is a person's recorded verdict on a control.

```json
[
  {"id": "oauth_conditional_access", "status": "failed", "rating": "failed",
   "current_value": null, "attestation": null},
  {"id": "directory_sync_enabled", "status": "failed", "rating": "failed",
   "current_value": "Off",
   "attestation": {"state": "setting_changed",
     "attested_at": "2026-10-20T15:04:00.220114Z",
     "comment": null, "attested_by": null}},
  {"id": "allowed_invite_domains", "status": "descriptive", "rating": "descriptive",
   "current_value": "example.com", "attestation": null}
]
```

**First entry.** No field gives the kind of control, but a `failed` status with a `null` `current_value` marks it as manual. A `failed` status does not always mean a value misses its recommendation, because an attestation that the response leaves out can cause it.

**Second entry.** `setting_changed` means the check fails on a value other than the accepted one, or the accepted risk was already recorded as ended. The end date may have come as well, because only the first applicable state is reported: `check_passing` (the check passes, so no risk needs accepting), then `setting_changed`, then `review_due`. `attested_at` is RFC 3339 in UTC, while `state`, `comment` and `attested_by` are nullable. The `comment` (2,000 characters at most) is empty because none exists or `comments_status` is not `available`. `attested_by` normally holds `type` `user_actor` and a `user_id` beginning with `user_`. It is `null` if the key has neither `read:compliance_user_data` nor `read:org_audit`, the account is deleted or being deleted, or the endpoint does not return who attested for the organization.

**Third entry.** This information-only control is reported without being rated, and its attestations never appear. The Security posture page also labels three other statuses Descriptive: `not_applicable` (the control does not apply), `not_evaluated` (the setting, or one deciding applicability, was unreadable) and `attestation_not_enabled`. Only that last status is rated `not_attested` rather than `descriptive`.